**Overriding one value in a saved request body**

A saved JSON or YAML body can be reused with a single value changed, without editing the file. When the Claude API's `ant` CLI gets a field from both a flag and the body document, the flag wins, and the remaining fields go out as written, even nested ones that match no flag. The mechanism is a document passed on stdin. Below, `--name` outranks any `name` in the file for this beta command:

```bash
ant beta:agents create --name "Researcher" < body.json
```